`CMA_LOGGING__FORMAT`, `CMA_LOGGING__LEVEL`, and `CMA_LOGGING__ERRORS` are the environment variables for the log settings of a self-hosted Claude Managed Agents server.

| File key | Default | Other values | Controls |
| --- | --- | --- | --- |
| `logging.format` | `text` | `json` | The log format |
| `logging.level` | `info` | `debug`, `warn`, `error` | The lowest level logged |
| `logging.errors` | `false` | `true` | Whether error messages of `4xx` and `5xx` responses are logged |

Once `logging.errors` is on, a logged message can quote a value that the client sent.